An agency's Mac technician, Priya, keeps an older Xcode 26 for client maintenance work and has just added Xcode 27.1. A developer wants to try a folding phone with Claude and asks what else the Mac needs.

The iOS Simulator pane in Claude Code Desktop (public beta, macOS) gets its devices from Xcode. The iPhone Duo simulator comes with the iOS simulator runtime of Xcode 27.1 or later; for Xcode 27.1, that runtime is iOS 27.1. If it's missing, Priya downloads it from Xcode's Components settings.

With two installs present, the pane uses the one `xcode-select` points at, so Xcode 27.1 or later must be selected. If it is installed as `/Applications/Xcode-27.1.app`, she runs:

```bash
sudo xcode-select -s /Applications/Xcode-27.1.app
```

She then quits and reopens Claude Desktop, which must be v4.29.0 or later for the iPhone Duo.